At a logistics company, the engineers, the dispatchers and the finance staff do very different work. Nkechi, the systems administrator, does not want all three teams to get an identical setup in Claude Enterprise, and she wonders where to begin.

The identity and access part of Anthropic's webinar "Configuring Claude: Guidance for Enterprise Admins" addresses her question. It teaches admins an order of steps. First, connect SSO and SCIM, meaning single sign-on and the standard for provisioning user accounts. Then use groups and custom roles to give each team the right access and tools. For Nkechi, groups and custom roles are therefore the means of treating her three teams differently, and they come after the SSO and SCIM connection. Anthropic's Customer Success team runs the webinar mostly as demos, with time set aside for live Q&A.